A web-testing agent, migrated from Claude Sonnet 4.5 to Claude Sonnet 5.6, combines a browser use toolset with a custom tool that writes test reports. Its requests now fail with a 400 error. The client still sends `fine-grained-tool-streaming-2025-05-14`, a beta header added earlier for the report tool.

On Claude Sonnet 5.6, that header returns a 400 error when the request includes a computer use or browser use toolset. The replacement is a per-tool setting. Remove the header, then add `eager_input_streaming: true` to every user-defined tool that needs it. A user-defined tool is one the developer defines, so here the setting goes on the report writer.

The same swap is recommended when migrating from Claude Sonnet 4 or Claude Haiku 4.5, and it applies even to applications with no computer use or browser use toolset, because Claude Sonnet 5.6 doesn't need the header.